An infrastructure lead has deliberately switched off command isolation on a lab server through its Claude Code managed settings. Users who connect from Claude Desktop over SSH see nothing about the sandbox, yet the monitoring team keeps receiving events, and some sessions display a message about policy.

In Claude Desktop 20.24353.0 or later, an SSH host whose Claude Code managed settings turn the sandbox off shows none of the sandbox status messages, and `/status` has no **Sandbox** row. The organization's collector still gets the event, with the `reason` `overridden`, which accounts for what the monitoring team sees.

The same managed settings should also set `parentSettingsBehavior` to `"merge"`. Without that value, they replace the whole Claude Desktop policy and not only its sandbox part, and the session can still show the policy message.